**How to unlink a Linked billing customer from Python**

This procedure applies to Linked billing in Claude Platform OAuth, a beta service. It ends a connection, the record tying a customer's Claude organization to their user profile in your organization.

1. Look up the `connection_id` (`ocon_…`) that you stored when the customer linked.
2. Put a client assertion, a JWT for your app's **Expected audience**, in the file named by `CLIENT_ASSERTION_FILE`.
3. POST the JSON revocation request with `httpx2`, which is installed with the Anthropic Python SDK:

```python
import os
from pathlib import Path

import httpx2

connection_id = "ocon_01HV9Z"
assertion_file = Path(os.environ["CLIENT_ASSERTION_FILE"])

response = httpx2.post(
    "https://auth.claude.com/v1/oauth/revoke",
    json={
        "connection_id": connection_id,
        "client_id": "clid_01ABcDeFgHiJkLmNoPqRsTuV",
        "client_assertion_type": "urn:ietf:params:oauth:client-assertion-type:jwt-bearer",
        "client_assertion": assertion_file.read_text().strip(),
    },
    timeout=10,
)
if not response.is_success:
    raise RuntimeError(f"Revoke failed: {response.status_code} {response.text}")

print(response.json()["revoked_connection_ids"])
```

4. Read `revoked_connection_ids`, which names the connections that this call ended. An empty list says there was nothing to end, most often because the connection was already over or the ID wasn't recognized. Repeating a request that sends `connection_id` is therefore safe. To be sure of the outcome, check whether the customer is still linked.
5. Delete the connection's OAuth tokens from your secret store, since they no longer work. The user profile remains and shows as **Unlinked**.

Expect new requests that bill the customer to stop within about 10 seconds in the typical case. Anything already running completes, and the customer is billed for it.